**Holding a pipeline until a batch has ended**

Requests in the Claude Message Batches API run asynchronously, so a later pipeline step that needs the output has to wait for them. In Python, the waiting is done by asking for the batch, stopping when its status reads `"ended"`, and otherwise sleeping for a while, for instance one minute. The method that fetches the batch on every round is `client.messages.batches.retrieve`.

```python
import time
import anthropic

client = anthropic.Anthropic()

def wait_until_ended(batch_id):
    while True:
        batch = client.messages.batches.retrieve(batch_id)
        if batch.processing_status == "ended":
            return batch
        print(f"Batch {batch_id} is still processing...")
        time.sleep(60)
```